**`CLAUDE_AGENT_SDK_DISABLE_BUILTIN_AGENTS` (Claude Agent SDK)**

Setting this variable to `1` removes a default of the Agent tool, the tool Claude uses to invoke subagents. Normally a call with no `subagent_type` gives Claude the built-in `general-purpose` subagent, which is available even if your application defines no agents. With the setting in place, the same call fails with `subagent_type is required`.

```bash
CLAUDE_AGENT_SDK_DISABLE_BUILTIN_AGENTS=1
```